Standard-speed fallback is the technique for Claude applications that prefer an ordinary answer now over waiting for fast mode capacity. The application catches the rate limit error from its fast request and sends the request again with `speed: "fast"` taken out. Claude in Microsoft Foundry works another way, because there the deployment determines the speed: the retry goes to a deployment of the standard model, for example `claude-opus-5-5` in place of `claude-opus-5-5-fast`.